**Q: What beta flag and API version should I send when reading a credential out of a vault with the Claude API?**

Anthropic's sample requests for the beta Retrieve a Credential endpoint send this pair of headers:

```
anthropic-version: 2026-10-21
anthropic-beta: managed-agents-2026-04-01
```

The endpoint is `GET /v1/vaults/{vault_id}/credentials/{credential_id}`, which returns one credential stored in a vault. The same two values appear in the samples for all three platforms: the Claude API at `api.anthropic.com`, Claude Platform on AWS, and Google Cloud (Anthropic managed). The dates differ, so take care not to swap them: `2026-10-21` is the API version, and `2026-04-01` is part of the beta name `managed-agents-2026-04-01`.